Automatic crawling of a team's AI impact assessment (AIA) folder by the policy-monitor skill is what a Google Drive connection adds to the ai-governance-legal plugin. Without Drive the plugin still works, and the user pastes in policies and assessments by hand. To make the connection from Claude Code, add the Drive MCP to the config or go through `/mcp`. From Claude Cowork, open Settings, then Connectors, choose Add, pick Google Drive and sign in. These steps appear as sample phrasing in the plugin's cold-start-interview skill.